**Tool reference: the Chamelio connector for Claude**

The Chamelio connector links Claude to Chamelio, a platform for in-house legal teams. Its listing on the Claude marketplace names 17 tools in alphabetical order. Sorted by what their names refer to, they fall into three groups.

*Documents and search (seven tools)*

- `search_documents`
- `global_search`
- `get_document`
- `get_signed_documents`
- `download_file`
- `list_document_types`
- `list_org_fields`

*Workflows, tasks and users (seven tools)*

- `list_workflows`
- `get_workflow_schema`
- `initiate_workflow`
- `list_tasks`
- `get_task`
- `list_users`
- `get_current_user`

*The Chamelio agent, which is Chamelio's AI legal agent (three tools)*

- `ask_chamelio_agent`
- `follow_up_with_chamelio_agent`
- `respond_to_agent_approval`

Seven, seven and three add up to the full set of 17.

Two statements in Chamelio's listing apply across all three groups. The first is about identity: "Every tool runs as the signed-in Chamelio user." A call to `search_documents` and a call to `initiate_workflow` are therefore both made as the person who signed in to Chamelio. The second is about limits on action: "The connector never approves, signs, edits or deletes contracts." Chamelio makes that claim for the connector as a whole, so it covers the agent tools, including `respond_to_agent_approval`, as well as the document and workflow tools.